**Q: Heavy Claude Code user here, months of transcripts. What does the session-report skill do if the analyzer's JSON turns out huge?**

The session-report skill in Anthropic's `anthropics/claude-plugins-official` repository sets a size check of 2MB. If the JSON produced by its analyzer, `analyze-sessions.mjs`, is larger than that, the skill tells Claude to trim two sections before embedding the data in the HTML report: `top_prompts` is cut to 100 entries and `cache_breaks` is cut to 100. The skill adds that both should already be capped. The instruction to trim applies only when the JSON exceeds 2MB.